**Q: I want to build an agent on the Claude API that makes videos for social media. What tools would you give it?**

Give it tools that Claude can combine in creative ways, which is a best practice for agent design. One example set has four tools:

- `bash` provides access to FFMPEG for video processing.
- `generate_image` creates images from prompts.
- `text_to_speech` converts text to audio.
- `post_media` uploads content to social platforms.

As with any agent, you supply a goal along with these tools, and Claude figures out how to combine them to achieve it. None of the four is a "make and publish a video" tool, yet together they let the agent create and post a video, or show a sample image for approval before going further.